**Q: How do I get rid of the advisor in Claude Code? Ideally so that a saved setting or launch flag can't bring it back.**

There are two levels. To stop using the advisor, the deprecated tool that lets Claude consult a second model, choose **No advisor** in the `/advisor` picker or run:

```
/advisor off
```

For what you describe, disable the tool entirely with an environment variable:

```
CLAUDE_CODE_DISABLE_ADVISOR_TOOL=1
```

With that variable set, the `/advisor` command becomes unavailable and Claude Code ignores any configured `advisorModel`, the setting that stores the saved advisor. The `--advisor` launch flag is still accepted, so a command such as `claude --advisor opus` runs, but the flag has no effect.